`mail.host` names the SMTP server that a self-hosted Claude Managed Agents server sends alert email through. On a Docker Compose deployment, give it the SMTP server's full hostname, such as `smtp.example.com`. The general rules for the setting still hold there: the value has no port, and the SMTP server's certificate must match it.

```yaml
mail:
  host: smtp.example.com
  from: cma-server@example.com
  recipients:
    - alerts@example.com
```